Midway through a rule review, a CFO asks whether the reviewer could suggest a better grouping and then create it for her.

The tres-rollup-review skill in the TRES Finance plugin for Claude Code does neither. It only computes a rollup rule's impact on sub-transactions and flags problems. It tells Claude never to propose new rollups or optimizations, because that is the job of the tres-rollup-rules skill, and never to execute mutations, so a review changes no data. What the CFO does get is backed by proof: every flag the skill raises must carry evidence in the form of a count, a date, a config value or a transaction hash. For a new or improved rule, she would turn to tres-rollup-rules.